A new operations engineer at an online tutoring company inherits a Claude Platform setup in which the previous team attached the company's own encryption key some time ago. A handover note claims that views of content by Anthropic staff are being logged "because we have the key." She wants to know whether that reasoning holds.

The logging she has in mind is Access Transparency, which creates an audit record of human access to covered content by Anthropic personnel. Attaching a customer-managed encryption key (CMEK) can turn the feature on, but an organization that already has a key attached might not have Access Transparency on. The presence of the key isn't proof.

To check, she contacts the company's Anthropic account representative, who can confirm whether Access Transparency is on. Until then, the claim in the handover note is unverified.